**Override or original: which model counts? And the advisor?**

*My Managed Agents agent is defined with one model, I override it when creating a session, and there's an advisor on a third. Which gets checked for async tools?*

The overridden one. When you create a session with async tools in Claude Managed Agents (beta, header `managed-agents-2026-04-01`), the API looks at the agent's model after any configuration overrides are applied. An override to an unsupported model therefore produces the 400 `does not support async tools` error (code `async_tools_unsupported`), even if the original model is supported. The advisor's model isn't checked for async tool support at all. The API does also check the model of every predefined agent that the agent lists, whether or not the session starts it.